**Decision guide: what to ask Crustdata for**

Crustdata: B2B Contacts, Prospecting & Recruiting, a plugin listed in the Claude marketplace on claude.com, covers sales prospecting, lead generation, recruiting and candidate sourcing through people search and contact enrichment. The right request depends on what you already hold and what you lack.

**You have a CRM list or a LinkedIn URL.** Either one works as a starting point. From it the plugin supplies B2B contact data, company data, funding and job changes.

**You know the person but cannot reach them.** Ask for people enrichment, which adds details to a known individual. It provides work emails and phone numbers.

**You need someone's background.** People enrichment also returns full work history and education.

**You know the company but little about it.** Ask for company enrichment. Crustdata supplies data such as the industry, headcount growth, funding rounds, investors, tech stack and web traffic.

**You want to see who is hiring for a kind of role.** Search the job listings. Crustdata filters them by company, title, location and posting date, so you can ask, for example, for recent postings with one title in one city.

**You care about a single employer's current hiring.** Ask Claude to pull that company's live openings, which is the other option that the plugin offers for job postings and hiring signals.